**I'm new to the TypeScript Agent SDK and strict null checks keep flagging my usage code. Which token usage fields can be null?**

`Usage` holds token usage statistics and is the `BetaUsage` type from `@anthropic-ai/sdk`. Only two of its fields are always numbers: `input_tokens` and `output_tokens`. The other ten can each be `null`:

- `cache_creation_input_tokens` and `cache_read_input_tokens`
- `cache_creation`, an object with `ephemeral_5m_input_tokens` and `ephemeral_1h_input_tokens`
- `server_tool_use`
- `service_tier`, `speed` and `inference_geo`
- `iterations`
- `output_tokens_details`
- `fallback_credit`, which `Usage` carries only if your `@anthropic-ai/sdk` is 0.115.0 or later

Guard those before use:

```typescript
const cacheReads = (usage: Usage) => usage.cache_read_input_tokens ?? 0;
```